"Just give me one ad," says a roofer who is short on time between jobs. His last campaign ran three headlines that were nearly identical, and when the money was gone he could not say what it had shown him.

The ad copy reference in the ad-manager skill, part of Anthropic's Small Business plugin, describes that exact trap. It argues that three headlines differing by only a word teach nothing even after USD 600 of spend. For that reason, its variants are meant to be distinct bets: one on the offer, one on the angle, and one on the format. The skill also covers the owner who wants a single ad. In that case it tells Claude to give one and to say which bet that ad is making, so the roofer still knows what is being tested.